Key-value pairs are displayed in a Zoom chatbot message through a `body` element with the type `fields`, as the partner-built Zoom plugin for Claude (anthropics/knowledge-work-plugins) shows in its chatbot example. Each pair becomes one entry in `items`, made of a `key` and a `value`, and a title in the message's `head` sits above them.

```javascript
{
  type: 'fields',
  items: fields.map(field => ({
    key: field.key,
    value: field.value
  }))
}
```

Messages of this kind are sent by the helper `sendMessageWithFields` in `utils/chatbot.js`.